Two developers of a real-estate listing writer disagree. One says Claude Sonnet 4.5 is gone, and the other saw it answer through Amazon Bedrock that morning. Their app calls the Claude API with `claude-sonnet-4-5-20250929`.

Both observations can be true. Claude Sonnet 4.5 is retired on Anthropic-operated platforms, with a retirement date of Nov 30, 2026. That date covers the Claude API, Claude Platform on AWS, Claude Models on Google Cloud (Anthropic managed) and Microsoft Foundry. Amazon Bedrock and Claude Models on Google Cloud (Google managed) set their own schedules, and Amazon Bedrock's `bedrock-runtime` still serves Claude Sonnet 4.5.

Because the listing writer uses the Claude API, the Bedrock exception does not help it. The suggested model to move to is Claude Sonnet 5.6, so the app replaces the old ID with `claude-sonnet-5-6`.